Part of the work happens in Anthropic's Verification Portal and part happens in your cloud when you want Anthropic programs to apply to Claude usage in a cloud account. The portal takes the account's ID and later checks the outcome. In between, someone who administers the account runs a short setup on the cloud side. Before going ahead, you check for reasons to wait, which is the first step of setup. The outcome is a linked cloud account: an AWS account, Google Cloud project, or Azure subscription that you've proved you administer.